**How to declare the conventions behind an OEE table in Claude for Manufacturing**

The daily-production-report skill in Anthropic's Claude for Manufacturing plugin gives Claude these instructions for making an OEE report state its own basis.

1. **Load the reference first.** The file `reference/oee.md` is to be loaded before anything is computed. It sets OEE = Availability × Performance × Quality.

2. **Choose the grain and name it.** OEE is computed per asset or per line, and the report says which. Averaging across a cell of five machines buries the single machine that is causing the trouble. The label follows the plant's vocabulary in the `## Plant context` block, whether its word is cell, line or work center.

3. **State the availability denominator.** The `onboarding` skill captures each site's definition of planned production time. Claude reads it from `## Plant context` and prints it in the report, since availability figures built on different denominators are not comparable between two plants or across one plant's change of definition.

4. **State the day convention.** For shifts that cross midnight, the per-site `production_day` rule assigns output either to the shift's starting day or to its ending day. The wrong choice relocates an entire shift of output, which makes one day look bad and the following day look good.

5. **Add one quality line under the table, on every run.** The wording depends on the export:
   - With a rework column: *quality = good ÷ (good + scrap + rework), first-pass yield.*
   - Without one: *quality = good ÷ (good + scrap); no rework column, so first-pass yield could not be applied.*

   The "no rework column" caveat is reserved for the second case. Printed against an export that does have the column, it misstates the plant's data.